**Q: How does the clinical-trial-protocol-skill keep track of how far along it is?**

It records progress in a file and reports it on screen. The clinical-trial-protocol-skill, part of Anthropic's anthropics/life-sciences repository, tells Claude to update `waypoints/intervention_metadata.json` after each step. That file holds the intervention information and status, and the full workflow checks its `completed_steps` array when resuming. For the user, the skill calls for progress indicators such as "Progress: 3/6 steps complete" or, for the two research steps, "Progress: 2/2 research steps complete". It also asks Claude to provide clear feedback on what is happening.